**Arguments of `events->send()` in PHP**

The `send()` method at `$client->beta->sessions->events`, in the beta namespace of the Anthropic PHP SDK, takes the session ID first, written positionally as `$session->id`. Next comes the named argument `events`, an array of event arrays. An event representing a user message sets `'type'` to `'user.message'` and supplies `content` as a list of blocks, such as a text block with its own `type` and `text` keys.

```php
$client->beta->sessions->events->send(
    $session->id,
    events: [
        [
            'type' => 'user.message',
            'content' => [['type' => 'text', 'text' => 'Summarize the open issues']],
        ],
    ],
);
```